The `quote-build` skill in Anthropic's Claude for Manufacturing plugin names two places where its delivery-date check finds the work centres for a job. One is the routing. The other applies to a geometry-derived operation, whose work centre comes from the machine class to work centre map held in the Plant context. The check counts the job's setup and run hours by these work centres.